**Q: Our system prompt for the Claude API has been patched for a long time. How much could cleaning it up realistically be worth during a migration?**

It depends on how dated the prompt is. One measured migration from an older Claude model to a current one tested two versions. With a heavily dated, extended prompt, upgrading the model alone barely moved accuracy, while auditing that same prompt recovered more than ten times the gap. With a milder prompt that had only light cruft planted in it, the gap was about 2×. The multiple grows with the amount of stale content, so a long-neglected prompt has more to gain. Those figures describe one migration; re-measure on your own eval.